**The `draft-07` reference in the MCP spec's schema**

While JSON Schema 2020-12 was being established as the default for embedded schemas in the Model Context Protocol (MCP), the schema describing the specification itself referenced an older version, `draft-07`. SEP-1613 (created 2025-10-06) listed this under its open questions and pointed to the tooling: the generator then in use supported no dialect other than draft-07. That generator was the `typescript-json-schema` package.